`artifact_type_design_enabled` in the Claude Compliance API refers to the organization setting that lets members create Design, one of Anthropic's built-in Artifact types. This setting is separate from the Claude Design setting, despite the similar name. The entry appears in the `updates` array of a `ClaudeOrganizationSettingsUpdated` activity returned by `GET /v1/compliance/activities`.

```json
{
  "type": "artifact_type_design_enabled",
  "current_value": false,
  "previous_value": true
}
```